The `multiagent_20261001` type of multiagent orchestration in Claude Managed Agents was configured narrowly for Anthropic's internal defect-search benchmark. Inline agents and dynamic workflows were both turned off, leaving one predefined agent as the only subagent. The orchestrator, the model that delegates the work, ran at `high` effort and called that agent once for each of the 201 corpus parts, with at most 25 calls in flight. Subagents kept their model's default effort: `high` for Claude Sonnet 5.5 and `medium` for Claude Haiku 5.5.